At a real-estate brokerage on Claude Enterprise, an office manager copies names by hand into the company's training system whenever agents say they've finished a course on Claude Academy, Anthropic's site of courses on using Claude. The brokerage's developer is asked to replace the routine.

The right tool depends on where the data must end up. The Admin API's enrollments endpoint fits when the brokerage's own systems need it: showing completed courses in a learning management system, matching completions with a list of teams or departments, or recognizing members who earn a badge. It needs an Enterprise Admin API key with the `read:academy` scope and isn't available to organizations with HIPAA readiness enabled.

If the manager only wanted to look at the organization's report, **Org reports** in Claude Academy shows it without code. Here the training system must display completions, so the endpoint is the choice.